**A scan result that changed from failing to `warn`**

A plugin version failed its content scan yesterday, and today the Claude Enterprise Plugins API shows it as `completed` with `warn` and the same `reason`. One explanation is a human decision in claude.ai by an organization owner, or by a member whose custom role can manage **Libraries**. The API response does not disclose such a decision, so any `warn` might be a failed scan underneath. The action that produces this result is called allowing the version.